**I'm pretty new to all this. I usually know exactly what I want in my head, but I struggle to get it across to an AI. Does the AI Fluency Framework have a name for that skill?**

It does: the skill is called Description. The AI Fluency Framework, taught in the Claude Academy course "AI Fluency: Framework and Foundations", defines Description as communicating effectively with AI. The course frames it as clear communication that forms a bridge between two things, your intentions on one side and the AI's capabilities on the other.

Description is one of the framework's four core competencies (the 4Ds), together with Delegation, Discernment, and Diligence, and like the others it develops through intentional practice.